**Worked example: reading a `BetaFederationIssuer` response from the Claude API**

An administrator calls Get Federation Issuer, the beta Claude API endpoint `GET /v1/organizations/federation_issuers/{federation_issuer_id}`, with an `org:admin` OAuth access token. A federation issuer is a registered external OIDC identity provider. The 200 response looks like this, with several placeholder values:

```json
{
  "id": "fdis_01SDCCSbTxrXDpWc1phhtcfK",
  "archived_at": "2019-12-27T18:11:19.117Z",
  "archived_by_actor_id": "archived_by_actor_id",
  "check_jti": true,
  "created_at": "2024-10-30T23:58:27.427722Z",
  "created_by_actor_id": "created_by_actor_id",
  "issuer_url": "https://token.actions.githubusercontent.com",
  "jwks": {
    "type": "discovery",
    "ca_cert_pem": "ca_cert_pem",
    "discovery_base": "discovery_base"
  },
  "jwks_polling_disabled_at": "2019-12-27T18:11:19.117Z",
  "max_jwt_lifetime_seconds": 0,
  "name": "github-actions",
  "poll_status": {
    "consecutive_failures": 0,
    "last_fetched_at": "2019-12-27T18:11:19.117Z",
    "next_poll_at": "2019-12-27T18:11:19.117Z"
  },
  "type": "federation_issuer",
  "updated_at": "2024-10-30T23:58:27.427722Z",
  "updated_by_actor_id": "updated_by_actor_id"
}
```

Start with identity. The `type` is `"federation_issuer"`, and `id`, `name` and `issuer_url` say which record this is. Here the provider is GitHub Actions, registered under the name `github-actions` with the URL `https://token.actions.githubusercontent.com`.

Two fields hold nested objects. In this response `jwks` has the `type` `"discovery"` and carries `ca_cert_pem` and `discovery_base` beside it. The second, `poll_status`, has three members: `consecutive_failures`, `last_fetched_at` and `next_poll_at`.

Three more fields sit at the top level next to those objects: `check_jti`, `max_jwt_lifetime_seconds` and `jwks_polling_disabled_at`. Code that looks for `jwks_polling_disabled_at` inside `jwks` or `poll_status` is looking in the wrong place.

The remaining six fields form three pairs, each a timestamp with an actor ID. Creation has `created_at` and `created_by_actor_id`, updating has `updated_at` and `updated_by_actor_id`, and archiving has `archived_at` and `archived_by_actor_id`.